**Q: I'm building a high-volume agent on the Claude API and don't want to over-engineer context management on day one. What should I add, and when?**

This sequence is a reasonable starting point:

1. **Right away:** turn on prompt caching for your tool definitions, which lowers their cost on subsequent requests.
2. **At 10 or more tools, or when baseline context usage gets noticeable:** add tool search, so definitions load on demand.
3. **When single conversations run long enough that early results stop mattering:** add context editing to remove old `tool_result` blocks (returned tool outputs).
4. **When you spot repeated chains of small tool calls that could be one batch:** consider programmatic tool calling, where Claude writes a single script for the chain.

Only caching belongs at launch. The other three wait for their triggers.